A storm response team is blocked by its spending limit at the worst moment, and Omar, the tenant administrator on call, needs to know whether an increase will help now or only tomorrow. He is also considering tightening another organization's limit to offset it.

In Claude for Government, changes to spend caps, the per-organization dollar limits for 5-hour and 7-day windows, take effect immediately. Once Omar raises or clears the response team's cap on the Billing page and clicks **Save caps**, the organization's next request is admitted. The same immediacy applies to reductions. If he lowers the other organization's cap below what it has already used in the current window, its next request is refused until the window resets. Suppose it has spent $300 in this 7-day window: a new cap of $250 would stop it right away.